The `thread` field of a Claude Messages API request has two shapes, one for each stage of a message thread (a beta, short-lived conversation copy on the server). The create shape accompanies the full conversation, `system` and `tools`:

```json
"thread": {"type": "create"}
```

The continue shape accompanies only the messages written since the previous response, and it names that response:

```json
"thread": {"type": "continue", "previous_message_id": "<previous id>"}
```

Both kinds of request need the `message-threads-2026-08-12` beta header.